**On-call runbook: three alerts from a multi-tool agent (Claude Sonnet 5.5, Messages API)**

This agent uses adaptive thinking, so it has interleaved thinking: Claude can reason after each tool result instead of only at the start of its turn.

**Alert 1: one turn used far more output tokens than `max_tokens`.**
Nothing has failed. The parameter is enforced request by request, and a loop of tool calls consists of many requests, so their sum can exceed the figure.
*Action:* If the whole turn needs sizing, give Claude a task budget. It serves as a target for the turn, which `max_tokens` cannot provide.

**Alert 2: cache reuse fell after a deploy.**
Check whether the deploy began dropping or clearing thinking blocks. With interleaving, more of these blocks lie between tool results, and removing or clearing one invalidates a greater portion of the cache.
*Action:* Review the history-trimming code. When returning a tool result, the loop sends the preceding response back whole, with its thinking blocks.

**Alert 3: tool calls follow one another with little reasoning.**
First decide whether it matters. On Sonnet 5.5, as on other models with adaptive thinking, Claude determines when a result needs thought and often skips it if the next call is obvious. Setting `display` to `"summarized"` in the `thinking` parameter lets you read what reasoning did occur.
*Action:* If Claude is moving on too fast from results that should change its plan, raise effort. A system prompt line that asks for reflection is the other remedy.